**Briefing: browser, mail and operating-system data under the srt Windows profile grant**

Anthropic Sandbox Runtime (`srt`) has alpha Windows support with a read grant over parts of the user's profile. This briefing covers the personal and system stores that the grant treats as protected paths, which are never granted and are denied to the sandbox group.

**Browsers, mail and password managers.** Protection extends to the `User Data` directories of Chrome, Edge and Brave in every channel, and of Chromium, Vivaldi and Yandex Browser. Opera's directories and the profile directories of Firefox, SeaMonkey and Thunderbird are included, as are `EBWebView` directories under `%LOCALAPPDATA%\<app>` and `%LOCALAPPDATA%\Microsoft\<app>`. The password managers on the list are 1Password, Bitwarden, KeePass and KeePassXC.

**Windows itself.** The registry hive entries are `NTUSER.DAT*`, `ntuser.ini`, `ntuser.pol` and `UsrClass.dat*`. Five stores are protected under both `%APPDATA%\Microsoft` and `%LOCALAPPDATA%\Microsoft`: `Credentials`, `Protect`, `Vault`, `Crypto` and `SystemCertificates`. Under `%LOCALAPPDATA%\Microsoft` the list adds `IdentityCache`, `TokenBroker`, `OneAuth`, `Windows\INetCookies`, `Windows\INetCache` and `Windows\WebCache`. The browser caches under `Microsoft\Windows` are denied, and not just left ungranted, since they contain cookie and history databases and pages fetched while signed in.

**A limit on one reported status.** Sometimes the deny on an exclusion cannot be written. If the object's own access list already gives the sandbox account no read, the grant reports it as `selfClosed`, meaning closed without the deny. For a directory, that finding covers the directory and what it hands down to objects created or already inheriting beneath it. It does not vouch for every object already inside, because the grant does not walk an excluded store and an existing object may have an allow of its own.